**How a tool's expected failure reaches the model in anthropic-sdk-python**

An expected failure inside a tool is reported to the model as an `is_error` result, and the tool runner of Anthropic's Python SDK is what sends it. For that to happen, the tool signals the failure by raising a specific exception class. According to the CLAUDE.md guide for contributors to anthropics/anthropic-sdk-python, that class is `ToolError`.